If an MCP provider accepts only one local port for sign-in, that port needs to be specified after Claude Code 2.1.341, which changed how the port is picked; the flag for it is `--callback-port`. Two other changes shipped in the release. A prompt appears before every use of a tool that lacks its own setting in a claude.ai connector limited by the organization. And unless the user asks otherwise, Claude is told to stop only programs it launched itself when working in auto mode.